**My recovery logic for refused grants is simple: throw the session away and create another. Why doesn't that seem to help?**

The backoff isn't tied to the session. After an authorization server refuses a workload authorization grant (beta, by request, in Claude Managed Agents), Anthropic backs off before sending another grant, and that wait applies to new sessions too.

You have two proper options. Sending the existing session another message is the normal way to try again. When waiting isn't acceptable, replace the `wag` credential, which requests a new token immediately. To replace it, record its current values, archive or delete it, and create a new one. Record the values first, because an archived `wag` credential has no `scope`, `aud_tenant` or `issuer` value.